Status codes 404 and 503 report two different availability problems on the Compliance API's local session endpoints, which serve Claude Enterprise sessions from users' machines. All three endpoints (list, single-session metadata, and messages) answer 404 with the message `Local sessions are not available.` if the parent organization does not have local sessions available. They answer 503 during periods when session listings or captured content are temporarily unavailable.